N26 named three areas of future focus in Anthropic's customer story about its use of Claude. The first was scaling the automations it already had. The second was tackling more intricate customer interactions using advanced models and agentic capabilities to enhance customer journeys. The third was growth and engagement initiatives, including rapid onboarding of new products and features along with personalized, contextual insights for customers.